An agent on Claude Haiku 4.5 that works with both screenshots and text draws on one 200k-token pool, because tokens from images are counted too. Claude Sonnet 4.5 (retired on Anthropic-operated platforms) has a pool of the same size. In both cases the number matches the context window available to the request. The Claude API reports it to these two models, and to no others, as the token budget of context awareness.